**Q: I assumed an empty `structuredPatch` from `Write` means nothing changed, and that `originalFile` always gives me the old text for an undo feature. Right?**

Neither assumption is safe. In the Python Agent SDK, the `Write` tool's `structuredPatch` is a list of diff hunks, each with `oldStart`, `oldLines`, `newStart`, `newLines` and `lines`. The list comes back empty in three cases: the file is new, nothing changed, or Claude Code skipped the diff. An empty list therefore doesn't prove the file is untouched.

`originalFile` holds the previous content, but it is `None` for a new file and also when the earlier content was too large to include. An undo feature has to handle `None` even when an existing file was overwritten.